The floor schematic in Claude for Manufacturing's `daily-production-report` skill drops nothing silently. An asset in the data with no machine on the plan is listed, with its figures, under "Not on the floor plan". A drawn machine with no asset is listed under "On the plan, not in the data". An asset that appears in the data after the layout was confirmed, and is on neither list, goes under "Not on the floor plan" with the note "new since the layout was confirmed". The skill does not place it on the drawing.